**Referencing private GitLab code from an organization marketplace**

Two private repositories both being on gitlab.com is not sufficient for one to supply plugins to the other's synced Claude organization marketplace (Team and Enterprise plans). The plugin's repository must also share the marketplace repository's top-level group or user namespace. That extra rule is specific to gitlab.com, and the general requirement is a GitLab host in common with the marketplace repository. In `marketplace.json`, the plugin source types that qualify for this private access are `url` and `git-subdir`.